A platform team at a freight company links its shipment-tracking tools to Claude Enterprise. They installed the link with `kubectl apply`, entered the wrong ID, and are now hunting for a way to rerun the first-run installer job.

No such rerun belongs in their fix. A Claude Enterprise MCP tunnel installed with `kubectl apply` always uses the option where you supply your own server certificate, and with that option the tunnel's setup component doesn't run when you deploy a corrected domain or ID. The team checks its certificate against the correct domain, renews it if a check fails, and applies the change in the cluster.

This guidance covers a research preview tunnel, recognizable in claude.ai by a **Beta** badge, a **Beta token** or a missing **Connect tokens** section, only from release 3.0.0 on.